Error results and tab reports do not mix in the Claude API's browser use tool (`browser_toolset_20260801`). Once your application sets `is_error: true` on a `tool_result`, the tab report stays out of it. The report is also excluded from results for anything other than a browser member call, and it cannot be sent twice within one result. Leaving it out is how you indicate that there is no tab state to convey. The report these rules govern is the `browser_state` content block.